While preparing a class on reading online contracts, a community college instructor named Priyanka picked Anthropic's consumer agreement as an example. One student asked whether clauses that limit liability protect only the company that wrote them, or whether other companies can benefit too.

Anthropic's Consumer Terms of Service give Priyanka a direct example. The update effective April 15, 2024 clarified that Anthropic's "Providers" are intended third-party beneficiaries of specified disclaimers and limitations of liability. That same update defined Providers to include Anthropic's affiliates, licensors, distributors, and service providers.

The word "specified" matters for the class discussion: the clarification concerns particular disclaimers and limitations of liability. To show students which ones, Priyanka should have them read the Consumer Terms of Service in full, as Anthropic encourages users to do.